Server-side tools in the Claude API run on Anthropic's infrastructure, and code execution is one of them. It lets Claude run code in a secure, sandboxed container. This differs from user-defined tools, where the application receives a `tool_use` block, executes the tool itself and sends back a `tool_result` message. With code execution, the developer executes nothing client-side. Including the tool definition in the request is the developer's part, and Claude handles the rest.